The hiring-screener skill in Anthropic's small-business plugin tells Claude not to decline a candidate because a fact is missing from the resume, such as a certification that is not listed. Claude is instead to mark the candidate "cannot assess" and draft a short question to them. The skill's reasoning is that "People who are bad at resumes are not bad at the job," and that silently dropping them is how a small business loses the hire it wanted over a formatting problem.